**The `"input_json"` chunk type in Python**

`"input_json"` is the value of `chunk.type` that marks a tool-argument event (`InputJsonEvent`) when Python code iterates over a streamed Claude API response that uses tools. Inside that branch, `chunk.partial_json` gives the newly arrived part of the arguments and `chunk.snapshot` gives the cumulative JSON from all chunks so far.

```python
for chunk in stream:
    if chunk.type == "input_json":
        print(chunk.partial_json)
        current_args = chunk.snapshot
```